# How to choose the content that Cowork events carry for a whole organization

Cowork monitoring, available on Team and Enterprise plans, exports events to an OpenTelemetry collector. Besides metadata, those events can carry content such as prompt text. An administrator picks that content once for the organization with the **Content capture** checkboxes. The job needs a role that can change **Data and privacy** settings, such as Owner.

1. Open **Organization settings > Data and privacy**.
2. Under **Monitoring**, open the Cowork item, such as **Cowork and Cowork in the cloud**.
3. Under **Content capture**, select one checkbox for each kind of content the collector should receive.
4. Save.

Not every organization has these checkboxes yet. If they don't appear, content capture is set on each device with the `otlpContentCapture` managed configuration key, whose categories match the checkboxes.

**User prompts** (`userPrompts`) adds the text of user prompts. Selecting it selects **Claude's responses** as well. After you save, clearing **User prompts** does not clear **Claude's responses**.

**Claude's responses** (`assistantResponses`) adds the text of model responses.

**Tool inputs** (`toolDetails`) adds the `toolDetails` content, for instance the arguments passed to a tool.

**Full model API traffic** (`rawApiBodies`) adds the request and response bodies of calls to the model. Those bodies hold prompts, responses, tool inputs, and tool results no matter which other boxes are selected. Cowork sessions on the user's computer carry this content. Some cloud sessions carry it too, so count on neither its presence nor its absence there. Chats never carry it.